Limits on price moves, promotion depth, restock size, and campaign budget, plus protected fields, are tested twice: once when a proposed write is staged and once more when it is applied. In between, the operator views the proposal as a preview card, identified by an ID the server generated. Campaigns, promotions, inventory actions, price changes, and listing updates all follow this route, known as a staged change in the Claude for commerce merchant agent.